People interested in Claude's Skills feature shared a common thread, according to Anthropic: they wanted more detailed guidance on building effective skills, "from planning and structure to testing and distribution." A skill teaches Claude a workflow once so that Claude applies it consistently. Anthropic said that it responded to this need by putting together "A complete guide to building skills for Claude," which it announced on January 29, 2026.